**A tool that doesn't count as a change to `tools`**

Editing the `tools` list of an ongoing conversation usually invalidates thinking blocks already produced by a model with preserved thinking, like Claude Fable 5.2. The Claude API detects the edit with its prefix check, a comparison of the content before each block with what was recorded for that block. One kind of tool is left out: a tool that hasn't entered Claude's context, because it enters only once something refers to it and nothing has yet. Such a tool is one marked `defer_loading: true`.